A platform team at a travel-booking company gets Claude API cost reviews from four product squads, each laid out differently, which makes them slow to compare. The team wants a shared template.

The `/claude-api cost-optimize` workflow supplies a report skeleton with this section order:

1. Scope, quality bar, baseline, platform, and pages fetched with dates
2. Token profile
3. Ranked shortlist of levers (cost-reducing techniques)
4. Proposed changes
5. Levers skipped and why
6. Next step or approvals needed

The last section holds a request for a measurement budget, an eval prerequisite, or the statement "no changes recommended". The section order and the shortlist's required columns are fixed, and the rest stays flexible, so each squad can adapt the details while the platform team finds the same material in the same place.